Before installing anything on his laptop, Marcus, a technical writer who also maintains his team's internal scripts, likes to know what kind of add-on he is getting. A coworker has recommended a plugin that restyles Claude Code in the Claude desktop app, and Marcus asks whether it runs code of its own.

It does. Modify Your Claude Code Desktop by MakeBox, the plugin in question, is described in the Claude marketplace as a mod. In that listing, a mod means a plugin that loads its own code inside Claude Code. So when Marcus adds this plugin to get one of its 39 themes with moving backgrounds, or to build a design with his own colors and logo, he is adding code from its developer that Claude Code loads. The listing names MakeBox AI as the maker of the plugin.